# Troubleshooting: a Claude Code subagent seems to ignore its frontmatter

**The subagent accepts edits although its file says `permissionMode: default`.** Look at the main conversation's permission mode. When it is `acceptEdits`, `bypassPermissions` or auto mode, Claude Code puts the subagent in the same mode and ignores the value in the file.

**A permission prompt comes from the subagent while the session is in `bypassPermissions`.** Certain actions aren't auto-approved by any mode. Check whether the subagent's tool call is one of them.

**The subagent stays in plan mode although it sets `acceptEdits`.** A main conversation in `plan` mode holds its subagents in plan mode, no matter which `permissionMode` they declare. A subagent running as an agent team teammate is the exception and follows the agent teams rules.

**Actions are denied with no prompt during planning.** See whether the subagent sets `dontAsk`. With the main conversation in `plan` mode, that value suppresses prompts, so whatever plan mode would have put to you for approval is refused instead.

**Some calls still run under `dontAsk`.** This is expected. The mode auto-denies the calls that would trigger a permission prompt, while most calls you previously allowed go ahead. A mod you installed can also approve some of the calls that would otherwise be denied.

**The subagent remembers nothing although it sets `memory: user`.** The `memory` field normally supplies a directory that survives between conversations, in which the subagent collects things like your preferences, your corrections and project decisions. It works only while auto memory is on. If the `autoMemoryEnabled` setting or `CLAUDE_CODE_DISABLE_AUTO_MEMORY` has turned auto memory off, the field does nothing, and the subagent starts without memory instructions and without the memory tool access.